**New to MCP here. My client read a file resource a while ago, and I'd like to know when my copy goes stale. Is there a message for that?**

Yes. The Model Context Protocol (MCP) 2026-07-28 specification defines `notifications/resources/updated`, with the schema type `ResourceUpdatedNotification`. A server sends it to the client to say that a resource has changed and may need to be read again.

You won't get it for every resource on the server. It is sent only for resources that your client opted in to, and the place to opt in is the `resourceSubscriptions` field of a `subscriptions/listen` request. Put the resource you care about in that field, and the server can then report changes to it on that subscription.